Michael Bridge, Co-Founder and CTO of Chronograph, described in Anthropic's case study how Claude Artifacts changed collaboration between the company's Product and Engineering teams. Chronograph, a private equity analytics platform using Claude Enterprise, relies on Artifacts for rapid prototyping. In Bridge's words, "Product can now create working Claude Artifact prototypes that efficiently convey the key capabilities of new features to engineering, turning PRDs into prototypes at speed." PRDs are product requirements documents.